Michael Moore, Cybersecurity Lead at Anthropic, wrote on December 18, 2026 that teams hesitate to patch because they fear an outage. His remedy is investment in automated tests, canary deployments, and fast rollback, which make a bad patch cheap to catch and undo. A team that can roll back or rebuild quickly, he says, can confidently let agents ship more patches. He also insists that each fix be verified on the running system: "A closed ticket is not evidence that the vulnerability is gone."